Putting `inferenceCredentialKind: "interactive"` in the managed profile does nothing when Claude Desktop on third-party (3P) takes its LLM gateway configuration from a bootstrap server. The server's response has to carry the key, and the app must be quit and reopened after the change. You can recognize this case by the error text: `no credential configured for provider "gateway"` accompanied by `bootstrap response failed validation`.